Priya maintains the Anthropic SDK for TypeScript (`@anthropic-ai/sdk`) and worries about a gap. Code that works inside the repository might still break for someone who installs the published package under a different runtime or bundler.

The ecosystem tests, in the `ecosystem-tests/` directory of the anthropics/anthropic-sdk-typescript repository, address that gap. They install the SDK from an `npm pack` tarball into small projects, then run those projects against a local mock server, `mock-server.mjs`. Because each project consumes the packed SDK, the tests check what users actually get across runtimes, module systems, TypeScript configs, package managers and bundlers. Priya runs all of them with one command, which builds, packs and runs every project:

```sh
pnpm test:ecosystem
```